**Three ways one eval run misleads a Claude cost search**

When a team searches model tiers and effort levels for a cheaper Claude configuration, each probe runs one cell (a model and effort pair) against a quality floor fixed before the search. A single result can deceive in its fail, its pass, or its price.

**A fail caused by the prompt.** Cruft is leftover prompt material from the older setup. In a measured migration on an ordinary workload, a lower tier at low effort missed the floor while that cruft survived. A later re-probe with a clean prompt passed, and the cell became the eventual winner.

**A pass caused by luck.** The noise bar is the score variation across repeats of one configuration. On a measured frontier-hard eval, the first cell probed failed at low effort, and the same tier at medium effort cleared the floor by a single point. That margin sat inside the noise bar, so the promotion rule requires a second run before the cell becomes the incumbent whose cost prunes other cells. Later data justified the caution. The configuration scored 11 of 20 when it was selected, and three fresh confirm runs with nothing changed scored 11, 6 and 11. A one-point margin at one repeat can turn out to be a 6.

**A price from the favorable end.** In the same migration, the cheapest selection pass suggested -50% against that model's high effort setting and -48% against the old-model baseline. Means over fresh runs gave -46% and -43%, and those means are the numbers to report.